**Why a direct message can't test a Claude Tag Google Cloud identity**

Trying a Google Cloud identity connection in a direct message with `@Claude` fails, because that conversation is a personal session running under your own account instead of an agent session. Move the test to a Slack channel where the connection applies, and start a new thread there. Claude reports this failure as HTTP 403, with a reason beginning `request blocked: federated connections work only in agent sessions`.